Custom visuals is a Claude feature that generates diagrams, charts and interactive visuals directly inside a conversation. Claude builds each one from scratch, shapes it to the specific question the user asked, and renders it inline as part of the response. The trigger is usefulness: Claude produces a visual when it would explain something better than text. The feature is in beta and is available to all Claude users on web and desktop, in both chat and Cowork.